Reviewing an internal proposal, a core facility director senses that the plan is fragile but cannot say why. The Parameter Fixation Strategy skill in Anthropic's bio-research plugin lists four warning signs of an over-constrained project, one with too many fixed parameters (the defining choices that must stay put).

The project sounds like "Use X to study Y in Z." When one assumption fails, everything fails. The scientist is attached to HOW more than WHAT. A technique-application match is being forced, with a tool pushed onto a problem it does not suit.

She can read the proposal against each sign in turn. According to the skill, too many fixed parameters create brittleness, and most failure modes in ideation involve fixing too many at the outset, such as system plus method plus application.